Roughly 30 nonprofits, members of Anthropic's design partner circle, took part in building a set of 14 skills and accompanying integrations for Claude. Fundraising, marketing, "your team" and "knowing your organization" are the four areas into which those skills fall. The set is called the Claude for Nonprofits plugin, and any nonprofit that has been verified finds it already installed.